**`APIStatusError` is my catch-all for Claude API calls in Python, so a network outage ends up there too, correct?**

No. `anthropic.APIStatusError` is the last, broadest branch for error *responses*, meaning the API actually answered. With a network failure or a timeout nothing comes back, and the Python SDK raises `anthropic.APIConnectionError` instead. Keep both branches, using the latest SDK version:

```python
except anthropic.APIConnectionError:
    print("Connection failed")
except anthropic.APIStatusError as e:
    print(e.status_code)
```

Streaming adds a gap. If the connection is lost after a stream has started, the API delivers no error event, and your `APIConnectionError` branch might not catch what gets raised. The reference on SDK error types shows what does catch that failure.